**We had Claude switched off in one Slack channel. After a Terraform apply it's on again, and I never wrote `enabled` anywhere. What happened?**

Leaving `enabled` out caused it. The Anthropic Terraform provider clears an omitted `enabled` on a Claude Tag channel or workspace resource, and Claude is on when no settings level sets it. Clearing a stored `false` therefore turns Claude on, unless the inherited value is `false`.

To keep Claude off, state it in the resource's `settings`:

```hcl
settings = {
  enabled = false
}
```

Also declare any `instructions`, `model`, `environment_id`, or `guest_policy` you want kept, since omitted ones are cleared too. The reverse surprise exists as well: clearing a stored `true` turns Claude off if the inherited value is `false`. The Claude Tag API is in beta, for Claude Enterprise organizations only.